Two per-profile files come out of interactive sign-in with the `ant` CLI for the Claude API, where a profile is the named record of a sign-in. One holds the credentials and is written whenever `ant auth login` signs you in. The other appears when a profile signs in for the first time. The credentials go to `credentials/<profile>.json`, and the file created at first sign-in is `configs/<profile>.json`.